**Q: Can I fill the prompt cache from a Message Batch without getting an answer back? I assumed `max_tokens` had to be at least 1.**

The minimum for `max_tokens` is 0, and that value does what you want. Setting `max_tokens` to `0` in the `params` of a request sent to `POST /v1/messages/batches` populates the prompt cache without generating a response:

```json
"max_tokens": 0
```

Normally `max_tokens` is the maximum number of tokens that the model generates before stopping. At zero, no response is generated, so use that value only for requests whose purpose is to populate the cache. The other required fields of `params`, `messages` and `model`, still have to be present.